A Claude Tag Bundle is a named set of access that Claude can use in a Slack channel or a Slack workspace. The access in a Bundle is of five kinds: connectors, Plugins, repositories, credentials, and domains. In the Claude API, a Bundle appears as the `BetaClaudeTagBundle` object, whose `type` is `"bundle"`. The endpoint that creates one, `POST /v1/organizations/claude_tag/bundles`, is in beta and requires `experimental-claude-tag-2026-10-21` in the `anthropic-beta` header.